# Troubleshooting: Claude Code Remote Control will not start

Remote Control lets claude.ai/code and the Claude mobile app drive a Claude Code session on your machine. The entries below cover four reasons it can be blocked.

## `Remote Control is disabled by your organization's policy`

`/remote-control` shows this message when your Enterprise organization manages access with custom roles and your roles lack a required permission. Two are needed together: the cloud sessions permission and the **Claude Code remote control** permission. Ask an Owner to review your roles and add whichever is missing at Organization settings > Roles.

## `Workspace not trusted`

`claude remote-control` exits with this error when two things are true at once. The directory is one you have not trusted yet, and the command's standard input or output is not a terminal, so it has no way to ask you. Run the command with both attached to a terminal, where it can show its trust question.

## Requests are routed through a gateway or proxy

Check `ANTHROPIC_BASE_URL`. Any host other than `api.anthropic.com`, such as an LLM gateway or a proxy, makes Remote Control unavailable. Remove the variable:

```bash
unset ANTHROPIC_BASE_URL
```

## Feature-flag evaluation is turned off

Either `CLAUDE_CODE_DISABLE_NONESSENTIAL_TRAFFIC` or `CLAUDE_CODE_DISABLE_FEATURE_FLAGS` disables Remote Control. Clear them in your shell:

```bash
unset CLAUDE_CODE_DISABLE_NONESSENTIAL_TRAFFIC
unset CLAUDE_CODE_DISABLE_FEATURE_FLAGS
```

The shell is only one of the two places to look. These variables can also be set in the `env` block of a `settings.json` file, and an entry there has to be removed too.